A remote MCP server can be turned into a claude.ai connector from the command line, provided the user is on a paid plan. Anthropic's terminal coding tool, Claude Code, gained this ability in version 2.1.335. The way to do it is the `--web` flag on the MCP add command, written in full as `claude mcp add --web`.